At a furniture retailer, a sidecar proxy stamps the Claude credential onto outgoing traffic, so the TypeScript support widget's server has never stored one. Its client setup carries an old line, `defaultHeaders: { "X-Api-Key": null }`, that told the SDK no key was coming from the app.

That line must change on the upgrade to `@anthropic-ai/sdk` v1, which uses Claude API version `2026-10-21` and sends API keys as `Authorization: Bearer <key>`. In v0, a client with no credential could say so with either `"X-Api-Key": null` or `Authorization: null`. Version 1 accepts only the second form:

```typescript
const client = new Anthropic({
  defaultHeaders: { Authorization: null }
});
```

A project that already wrote `Authorization: null` under v0 can keep it. Review the proxy during the same upgrade: one that reads or sets `X-Api-Key` should be changed to use `Authorization`.